**A question from a new teammate: "The agent exists, so where is the weather?"**

*The question.* "I ran this with the Python SDK against Claude Managed Agents, the beta. In my session I asked about Lisbon and no forecast arrived."

```python
agent = client.beta.agents.create(
    name="Weather Agent",
    model="claude-opus-5-6",
    tools=[{
        "type": "custom",
        "name": "get_weather",
        "description": "Get current weather for a location",
        "input_schema": {
            "type": "object",
            "properties": {
                "location": {"type": "string", "description": "City name"},
            },
            "required": ["location"],
        },
    }],
)
```

*The reply.* Your call is correct. It defines an agent with a single custom tool, `get_weather`, and because `tools` contains no toolset entry, the agent has no built-in tools to fall back on. What it defines, though, is only the interface. Nothing in it looks up weather.

A custom tool call runs in three steps, and two of them are yours. First, Claude emits a structured request for `get_weather` with a `location`. Second, your code performs the lookup. Third, you return the result to the session. Claude does not execute custom tools, and these calls are among those that pause the session. Your application has to receive the call and answer it so that Claude can use the result and continue the task.

When you write the handler, avoid forwarding your weather provider's entire payload. Send only the fields Claude needs to decide what to do next, for instance the temperature and conditions. A bloated response wastes context and buries the useful part. If the result identifies a place or station, prefer something stable and meaningful, like a slug or a UUID, over an opaque internal reference.